**Am I right that the Conviso MCP Server has tools for trends over time, like MTTR and risk score?**

Yes, it lists one for each. The Conviso MCP Server, a Claude marketplace plugin that lets MCP clients read and write Conviso Platform data, includes `get_mttr_over_time` for MTTR over time and `get_overall_risk_score_history` for the history of the overall risk score. A date tool, `get_today_date`, appears in the same tool list.

```
get_mttr_over_time
get_overall_risk_score_history
get_today_date
```

These three are listed alongside the server's tools for individual kinds of Conviso Platform data, such as `get_issues`, `get_projects` and `get_assets`.